Starting a knowledge-base assistant for a manufacturer's field engineers, a developer picks Claude Opus 5.6, the model aimed at long-running agentic coding and knowledge work. She must decide how many tokens it should spend before she has any test data.

The effort parameter sets this, and Claude Opus 5.6 supports all five levels from `low` to `max`. The recommended start is `medium`, the default, written out explicitly:

```python
response = client.messages.create(
    model="claude-opus-5-6",
    max_tokens=4096,
    messages=[{"role": "user", "content": "Summarize common causes of pump cavitation"}],
    output_config={"effort": "medium"},
)
```

With that Python baseline running, she tests other levels on the engineers' real questions. Tasks whose quality holds at `low` can use `low`. A higher level is justified where the gain in quality is worth the extra cost.